**Q: Someone told me certain Zoom meeting UUIDs have to be URL-encoded twice, but not all of them. Is that real?**

It is. A UUID identifies one specific meeting instance in the Zoom REST API, and the Zoom Plugin's API Architecture reference says that UUIDs which begin with `/` or contain `//` must be double URL-encoded in paths such as `/v2/past_meetings/{uuid}`. All other UUIDs are encoded once. The example UUID below starts with a slash, so it needs the second pass:

```javascript
// UUID: /abcABC123==
// Single encode: %2FabcABC123%3D%3D
// Double encode: %252FabcABC123%253D%253D  ← Required
```

The double-encoded form, `%252FabcABC123%253D%253D`, is the value that belongs in the request URL.